**Q: Does the agent in the Claude Agent SDK email-agent demo invent each one-click operation from scratch, or do I have to hard-code every one in advance?**

Neither description fits. Actions, the one-click operations in the email-agent demo's chat interface, use a hybrid template + instantiation model. A template defines a user-specific pattern and includes a handler function, the code that carries the operation out. The chat agent then instantiates that template during the conversation by supplying precise parameters.

Take a template for sending payment reminders to ACME Corp. The template holds the handler. When the user mentions following up on an invoice, the agent creates an instance of that template with the particular invoice number, amount, due date and days past due filled in.